Fast responses achieved through intelligent caching, and results made up only of real Reddit data with no fake metrics, are two reasons a Claude marketplace listing gives for choosing a Reddit plugin for Claude Desktop. The listing labels the first "Smart Caching" and the second "Clean Data." Both claims describe Reddit MCP Buddy.